**Q: Beginner question. What shape does `.withResponse()` give back when I chain it onto a Claude Messages call in TypeScript?**

In the Anthropic TypeScript SDK it resolves to an object with two fields you can destructure: `data`, the parsed result, and `response`, the raw `fetch()` `Response`. One request gives you both:

```typescript
const { data, response } = await client.messages
  .create({
    max_tokens: 1024,
    messages: [{ role: "user", content: "Hello, Claude" }],
    model: "claude-opus-5-6"
  })
  .withResponse();

console.log(response.headers.get("X-My-Header"));
console.log(data.content);
```

For a call like this, the SDK reads and parses the body before returning. Two cases differ: with `stream: true` or a file download, the body isn't read first, and `data` is the unread stream or `Response`. An error status makes `.withResponse()` throw an `APIError`.